**An Agent Skill that a given request never uses costs nothing, correct? I've been treating extra Skills as free.**

They carry a cost even when unused. Every loaded Skill contributes metadata, meaning its name and description, to the system prompt, and those entries compete for attention. When too many Skills are active at once, Claude might fail to select the right one or miss relevant ones entirely. That is a drop in recall accuracy.

The general guideline is to limit how many Skills are loaded simultaneously and to find the limit by measurement. Run your evaluation suite as you add Skills, watch recall accuracy, and stop adding when performance degrades. Separately, a Claude API request supports at most 20 Skills.